`clear_thinking_20251015` is the identifier of thinking management, a context editing strategy for Claude 4 models. Context editing automatically manages the context of long sessions, and this strategy is the one responsible for extended thinking blocks. It has one stated condition: thinking must be enabled. The companion strategy, tool use clearing (`clear_tool_uses_20250919`), addresses old tool results instead.